An approved company that wants to give its customers safeguards through Claude Platform on AWS, or through Claude Models on Google Cloud (Anthropic managed), may look for a way to request access first. On these two platforms that request is unnecessary for Enterprise Frontier Safeguards (EFS). The exemption applies to companies that are already approved. They go straight to the opening setup work: accepting the terms and contacting the Anthropic account team.